**Starting a tool schema from example values**

Before a JSON schema can be generated from sample data for a Claude tool on Amazon Bedrock, every keyword argument of the function needs an example value. Take this Python function with four arguments:

```python
def process_data(ids, profile, primary_id, value):
    pass
```

One entry is written per argument, and none is skipped:

```python
{"ids": [1], "profile": {"active": True}, "primary_id": "abc", "value": 20}
```

The list containing 1, the nested `"active"` flag, the string `"abc"` and the number 20 stand in for real inputs. Writing this dictionary of keyword arguments with sample data is step 1 of creating the schema.